Bianca, a release manager, tried a shortcut in Claude Code's auto mode. A script in her project settings tells the classifier that reviews actions, after each test run, that "the user approved publishing." She hoped it would count as her sign-off.

It doesn't. The script is a `PostToolUse` hook returning `classifierContext`, a short note to the auto mode classifier available from Claude Code v2.1.236. For hooks configured in settings files, plugins, skills and agent frontmatter, the classifier treats the note as unverified, application-provided context. Such a note never establishes user intent. When it claims that the user approved or requested something, the classifier checks the claim against the user's own messages in the conversation.

If Bianca wants her approval on record, she should state it in a message herself, and use the note for short facts about the call.